A veterinary clinic's booking software runs only on a desktop, so a developer lets `claude-opus-5-5` operate it through the computer toolset in the Python SDK (beta). Receptionists notice that the mouse stays still until Claude has finished writing its whole reply.

That pause is the default: the SDK tool runner, which drives the agentic loop, waits for the response to end before it runs the turn's calls. Early start is the tool runner option that lets a browser or computer call begin while the response is still streaming.

The trade-off matters for a click like "Cancel appointment". Once a call has started, it can't be taken back. If the response is then cut off, say at `max_tokens`, or the developer's loop stops early, the click still happens, and Claude never reads what it returned.